If a gallery search for "Claude" in the Entra Admin Center returns no match, single sign-on (SSO) setup with Microsoft Entra ID can still go ahead. The admin picks **Create your own application**, enters "Claude" as the name, chooses the option **Integrate any other application you don't find in the gallery**, and finishes with "Create". When Claude does appear in the gallery, selecting it is the route to take. Both paths begin at **Enterprise applications → New application**.